The operator guide, `operator-guide.md`, is included in the archive of every self-hosted Claude Managed Agents release and is written for that version. Have Claude read it, and Claude can then help with three kinds of work: configuring your server, running it, and writing code that connects to it. You install each release of the self-hosted server yourself, and each archive brings the guide that matches the version inside it.